Swapping the MCP servers on an existing session triggers the same validation that a new session faces in Claude Managed Agents (beta). At creation, and again at an update to `mcp_servers` (`mcpServers` in Java and PHP, `McpServers` in C#, `MCPServers` in Go), every server's host has to appear in `allowed_hosts`, or the request is rejected. Adding the host fixes that, but it also opens the host to sandbox code, so do it only for servers you run or trust. This validation applies in `limited` environments where `allow_mcp_servers` is off, its default.